# Decision Guide: Offer Delivery and Interview Plan in job-post-builder

Two fields in the Phase 1 role intake of job-post-builder, a skill in Anthropic's Small Business plugin, call for a choice from the person who is hiring.

## Choice 1: How should the offer letter be delivered?

The skill records this in Phase 1 so that the right Phase 5 and 6 path is clear before any writing starts.

- **To have the envelope prepared, pick "Send via DocuSign".** The skill opens DocuSign in Chrome, uploads the letter and sets up the envelope. It saves a draft for review before sending.
- **To handle routing personally, pick "Word doc only".** The skill saves the offer letter as a `.docx` and stops there.

## Choice 2: Is there an interview process already?

- **If there is one,** describe its stages to Claude.
- **If there is none yet,** the skill directs Claude to propose a sensible default that depends on role level and company size. Claude is to get confirmation of that proposal before it proceeds.

A business under roughly 25 people has its own shorter, owner-run default. For a mid-senior individual-contributor (IC) role at a larger company, the proposal has five stages:

| Stage | Interviewer | Focus |
|---|---|---|
| Phone screen | Recruiter | Communication, baseline fit, logistics |
| Hiring manager interview | Hiring manager | Scope, ownership, role-specific depth |
| Peer interview | Team member | Collaboration, working style |
| Skills or case exercise | Senior IC | Relevant technical or domain depth |
| Final or culture interview | Skip-level or exec | Values, long-term trajectory |

A skip-level is a manager one level above the hiring manager.